Recording a GIF or opening a new browser tab can make Claude Code stop for approval when it drives Chrome. The same approval request shows up for `tabs_context_mcp` with `createIfEmpty` set, and for any `browser_batch` call that contains one of those actions. GIF recording and tab opening go through silently in an interactive CLI session where bypass permissions mode is available and feature-flag fetching is turned off. The permission mode that produces these prompts is plan mode.